**How to Research an Unreal Wrapper Problem with the Zoom Plugin**

These steps follow the guidance of the Zoom plugin, a Claude plugin for Zoom integrations kept under `partner-built/zoom-plugin` in Anthropic's `knowledge-work-plugins` GitHub repository. They apply when a question concerns the Unreal wrapper for the Zoom Meeting SDK, the layer that an Unreal Engine project works through, as distinct from the native Meeting SDK.

**Step 1: Find the entry point.** Open `skills/meeting-sdk/references/unreal.md` inside the plugin directory. This file is the Meeting SDK skill's stable pointer for Unreal wrapper questions. Its starting instruction is a single relative link:

```
../unreal/SKILL.md
```

**Step 2: Read the wrapper docs before anything native.** The pointer file's advice is to "Treat wrapper docs as wrapper behavior source of truth first." What the wrapper does is therefore taken from the wrapper's own documentation.

**Step 3: Cross-check where parity is indicated.** After the wrapper docs, compare base semantics against the native Meeting SDK reference. Do this where the wrapper notes indicate parity, that is, where they signal that wrapper and native SDK match.

**Step 4: Look up known contradictions and lag risks.** The pointer file assigns those two topics to a separate document, again given as a relative path:

```
../unreal/references/versioning-and-compatibility.md
```

Both links are written relative to `references/unreal.md`, and both lead into an `unreal` directory that sits beside the `references` directory in the Meeting SDK skill.